The server values file is the place to size a self-hosted Claude Managed Agents server on Kubernetes: under `server.resources`, `requests.cpu` holds the CPU figure and `limits.memory` holds the memory figure. Docker Compose handles the same need differently, because there you size the host. Both routes serve dynamic workflows, the beta feature in which an agent writes a script that starts many agents and combines their results. Extra capacity is recommended when runs often approach 128 workflow agents at once, the per-server number with the default `scheduler.max_concurrent_turns`.